Month's end finds a freelance marketing consultant with a spreadsheet of campaign numbers and a client who reads nothing longer than a page or two. He wants a short write-up in Google Docs showing how the work performed, grounded in the figures he already holds.

Among the 12 skills in Automations.app's Google Docs Skills plugin for Claude is `google-docs-client-report`. It builds concise Google Docs performance reports from supplied metrics and evidence. The word "supplied" tells him what his part is: he provides the numbers and the supporting material, and the skill builds the report from them. Because the reports are concise, the format suits his client's reading habits. He gets the skill by adding the plugin, listed in the Claude marketplace as Google Docs Skills - Automations.app, through its "Add to Claude" button.